Zoltan Mwangi wants to contribute a fix to how noisy findings are filtered in Anthropic's claude-code-security-review repository and needs to know which file to open. The README describes the `claudecode/` directory as follows.

`github_action_audit.py` is the main audit script for GitHub Actions, and `prompts.py` holds the security audit prompt templates. Filtering is handled by `findings_filter.py`, which contains the false positive filtering logic, and `claude_api_client.py`, the Claude API client used for that filtering. `json_parser.py` provides JSON parsing utilities, and `requirements.txt` lists the Python dependencies. Files matching `test_*.py` are the test suites, and `evals/` holds tooling for testing Claude Code on arbitrary pull requests.

Zoltan starts with `findings_filter.py` and `claude_api_client.py`, then looks through the `test_*.py` files.